On Monday, the founder of a tool-rental marketplace swaps her individual Claude Ultra subscription for a Claude Team plan so that two co-founders can join. Her listing-description generator runs on the Claude API credits that Ultra included, and she expects the team's credits to flow into the same Claude Console organization by themselves.

They need a new claim. Upgrading from Max or Ultra to Team ends the link to the Max or Ultra plan, and a Team owner can claim the team's credits only after the Team plan has been active for 7 days. Once that week has passed, a Primary Owner or Owner who also holds the Admin or Billing role in the Console organization opens **Organization settings > Billing** on claude.ai and selects that organization in the **API credits** section.